A car-repair diagnostic app uses one Claude client for several kinds of API calls. Before turning on automatic backup models, the lead engineer wants to know which calls will be affected and whether his existing error handling still matters.

The scope of the beta client-side refusal fallback middleware is narrow. It handles Create a Message calls made through the SDK's beta namespace, whether they stream or not. Every other call on the client passes through untouched, which includes a Create a Message call made outside the beta namespace.

His error handling stays as it is. The only trigger for a retry is `stop_reason: "refusal"`, which marks a declined request. If the first request fails with an error, the middleware doesn't move to a backup model, and the error reaches the app as usual.